**Q: If a third-party connector is in Claude's directory, Anthropic hosts it and handles my data, doesn't it?**

No. For any connector built by someone other than Anthropic, Anthropic doesn't run the connector's servers and has no control over how the connector handles your data. This holds for every label: Verified (checkmark, tools tested by Anthropic), Community (screened but not reviewed in depth) and Custom (added by you, not reviewed).

The developer also decides which tools the connector exposes to Claude and can change that set at any time, including after Anthropic's review. A listing in the Claude Connectors Directory tells you how much review took place, while operation of the connector remains with its developer.